**Questions and answers: improving a Claude prompt and knowing that it improved**

**What is prompt engineering meant to achieve?**
Its purpose is to help Claude understand exactly what is being requested and how it should respond. Prompt engineering is a collection of best practices for writing prompts and improving them.

**If I follow those practices, how do I know that an edit helped?**
Writing technique alone does not measure the result. That job belongs to prompt evaluation, which is automated testing that gives objective metrics on a prompt's effectiveness. After a change, an evaluation pipeline shows immediately whether performance went up or down.

**Why does that matter for iteration?**
It lets a developer change a Claude prompt with confidence. Without scores, each edit is a guess about whether the prompt got better. With a pipeline, the developer knows whether the improvement actually works, and also sees when an edit hurts.

**Can I compare two wordings of one prompt?**
Yes. Comparing different versions of the same prompt is one of the things evaluation supports, along with testing against expected answers and reviewing outputs for errors.

**Is evaluation worth the effort?**
It does demand more time and resources at the start. That investment is repaid when an application needs production-ready Claude prompts that are reliable and behave consistently across diverse user inputs.